For an afternoon, Hana has been opening design files one by one to find every tab bar in her company's education app, then messaging engineers to ask which ones shipped and who looks after them.

A pattern consistency audit in Claude Cowork, in which Claude finds existing surfaces that already solve a design problem, handles both searches through connectors. A connector lets Claude work directly with a tool, and Hana adds one for each tool she wants Claude to use. The Figma connector lets Claude search her component libraries and shipped files for every instance of the pattern. The GitHub connector lets Claude find where the pattern is implemented in the product and who owns that surface. She connects Figma and GitHub, and she controls the permissions and access.